Haiku is the Claude Code model for small, fast jobs. It is best for quick questions, formatting, mechanical edits, and rapid iteration, where speed wins. It should not be given large jobs: using Haiku for something like a 12-file refactor is asking for a re-do. You can drop to Haiku in the middle of a Claude Code session by typing `/model` and selecting it.